**A file replaced behind its link**

Someone re-uploads a diagram that a Claude API conversation references by URL, and the bytes no longer match the first fetch. Preserved thinking, which checks history before each replayed `thinking` block, counts that as changed media. Had only the link rotated while serving the same bytes, it would pass, since the URL string is not what gets compared. Re-uploads and re-signing are the usual leads for `content[j] (image) changed` in a `prefix_diff.py` diff, pattern `image_url_resigned`, kind `media_content_changed`.